Effort is the preferred control for steering adaptive thinking, the mode in which Claude decides on each request whether to reason and for how long. Its levels (`low`, `medium`, `high`, `xhigh`, and `max`) are calibrated, whereas a prompt's effect is sensitive to the exact words used. Prompt guidance remains an option on the Claude API, and when one phrasing doesn't change how much Claude thinks, the next step is to replace it with a more direct phrasing.